`client.beta.environments.work.stats()` in the Anthropic Python SDK takes an environment ID and reads the queue statistics of that self-hosted Claude Managed Agents environment (beta). The result has the type `work_queue_stats` and four fields, available as attributes: `depth`, `pending`, `oldest_queued_at` and `workers_polling`.

```python
import os

import anthropic

client = anthropic.Anthropic()

stats = client.beta.environments.work.stats(os.environ["ANTHROPIC_ENVIRONMENT_ID"])
print(f"depth={stats.depth} pending={stats.pending}")
```